The `--yes` flag makes `ant apply` carry out its plan when no terminal is attached. `ant apply` is the `ant` CLI command that syncs Claude Managed Agents definition files, and it normally asks before creating resources. In a shell without a terminal, such as a coding agent's shell, it prints the plan and exits unless `--yes` is present. The flag represents the user's approval, so a coding agent shows the dry-run plan first and adds it only after the user says to go ahead.

```sh
ant apply --yes agents/<name>.md environments/<name>.yaml
```